**Q: Suppose the stress test doesn't come back. Do I lose the whole risk section of the drift analysis?**

No. The portfolio-rebalance-review skill in Anthropic's Claude for Financial Advisors plugin folds the results of Step 2b (Portfolio Analytics) into the drift analysis's Risk & Scenario Analysis section as three independently omittable reads:

- Volatility & risk drivers
- Stress test impact
- Allocation vs. closest model

A read that didn't come back from the analytics platform is omitted on its own and never takes the other two out with it. If only the stress read is missing, the section still shows Volatility & risk drivers and Allocation vs. closest model.